Suppose a multi-turn application streams some Claude API calls and not others, and another model takes over one refused request on the server side. The developer needs to know what the response holds in the streaming case, what it holds in the non-streaming case, and what to send back when the next turn begins. Claude Platform documents all three under Server-side fallback responses.